**Q: I'm setting up account health tracking in Claude Cowork. Which systems are worth connecting? I assumed Zendesk gets added the same way as Salesforce.**

The suggested connectors for account tracking are Salesforce, Google Drive and Zendesk. Connectors let Cowork work directly with your systems, and you set them up under Customize → Connectors. Zendesk differs from the other two in that you add it as a custom connector. With it in place, Cowork can read open and recently solved tickets, so its red, yellow or green health call on an account reflects what your support team is actually seeing.